`email:read:thread` is the granular OAuth scope for getting a specified Zoom Mail email thread, according to the granular scopes reference in the partner-built Zoom plugin of Anthropic's knowledge-work-plugins repository. Five more scopes cover the other thread endpoints. `email:read:list_threads` lists threads in the mailbox, `email:write:thread` updates a thread, and `email:delete:thread` deletes one. `email:write:trash_thread` moves a thread to the TRASH folder, while `email:write:untrash_thread` moves it back out. All six have an `:admin` variant, such as `email:read:thread:admin`.